**How to fetch and present financial issues in TRES Finance**

Financial issues are problems that TRES Finance detects while calculating cost basis, including negative balances, missing fiat values and circular transfers. The tres-cost-basis skill, part of the TRES Finance plugin for Claude Code, gives Claude this procedure for reviewing them.

**1. Run the `financialIssue` query.**

```graphql
query FinancialIssues($limit: Int, $offset: Int, $severity: String) {
  financialIssue(limit: $limit, offset: $offset, severity: $severity) {
    totalCount
    results {
      id
      type
      severity
      message
      balanceImpact
      assetClass {
        id
        symbol
        name
      }
      assetClassId
      internalAccount {
        name
      }
      internalAccountId
      tx {
        identifier
        timestamp
      }
      subTx {
        id
        amount
      }
    }
  }
}
```

**2. Write filter values in lowercase.** The API matches the values stored in its database, so `severity` accepts `"high"`, `"medium"` or `"low"`.

**3. Leave `type` out of the filters.** That filter relies on internal DB values that may differ from the display names. Fetch all issues, then filter or group them when presenting.

**4. Read each `type`.** A `missing_fiat` issue marks a sub-transaction without a fiat price. It affects the accuracy of the cost basis, and a bulk fiat edit can resolve it. A `negative_balance` issue means inventory fell below zero because more was sold than acquired, and the usual explanation is that inflow transactions are missing.

**5. Group by severity, with HIGH first.** The most common result is a handful of HIGH severity `missing_fiat` issues together with many LOW severity `result_was_rounded` issues. The skill therefore has Claude report the LOW ones as a count and not one by one.